Overnight, an invoice reconciliation worker loses its connection, reconnects, and then sits waiting forever. The agent had finished during the outage, so nothing more arrives.

A C# client for Claude Managed Agents (beta, under `client.Beta`) avoids this by checking whether the work is over before reading the new stream. It reads `(await client.Beta.Sessions.Retrieve(session.ID)).Status` and the session's event history, then stops in either of two cases:

- The session is `terminated`.
- The newest status event is an idle whose stop reason is something other than `requires_action`, and no `user.message` or `user.define_outcome` event follows it.

In both cases the stream would send nothing to end the loop, because it delivers only later events. An idle with `requires_action` is different: the worker carries on and answers the calls still waiting. In C# that stop reason is the type `BetaManagedAgentsSessionRequiresAction`.